Better prompt caching was the reason Claude Code began holding the output style constant from the moment a session starts. This behavior came with version 2.1.73 on March 11, 2026. From that release, the place to handle output style was the `/config` command, which replaced a dedicated command that was deprecated at the same time, `/output-style`.